**Q: About to send our first real traffic to Claude in Microsoft Foundry. Whose data terms cover it, and is there anything to check first?**

Anthropic's data use terms apply to you as a customer using Claude through Microsoft Foundry. They are published at https://www.anthropic.com/legal. In this arrangement Anthropic acts as an independent processor for Microsoft, and Anthropic provides its safety and data commitments.

There is one check with a timing condition attached. If you have data retention or HIPAA requirements, review the data handling rules for Claude in Microsoft Foundry before you send any data, not after the first requests have gone out. Reaching Claude through Azure does not remove that step, and it does not take you outside Anthropic's terms.